For work that isn't in files, connected tools, or on the web, such as resizing images in a photo editor and exporting them to a folder, Claude can operate the program through the screen, mouse, and keyboard. Expect to see the cursor move and text being typed by Claude during the task. This capability in the Claude desktop app is called computer use. It is in beta, and after it is enabled in Settings it starts either on direct request or on Claude's own initiative when a task calls for it.